**Foundry is Foundry, right? I saw Claude Fable 5.2 supports async tools there, so my Azure-hosted setup should be fine.**

The hosting matters. Microsoft Foundry (hosted on Anthropic) supports async tools on 14 models, Claude Fable 5.2 among them. Microsoft Foundry (hosted on Azure) supports them on seven: Claude Opus 5.5, Claude Opus 5, Claude Opus 4.8, Claude Sonnet 5.6, Claude Sonnet 5.5, Claude Sonnet 5 and Claude Haiku 5.5.

The Azure-hosted list has no Fable model, no Mythos model and no Claude Opus 5.6. If your Azure-hosted app needs async tools, the Messages API feature that lets you report a slow tool call as running and send its result later, pick one of those seven.